**One managed source is not always enough to lift deny rules**

When Claude Code has more than one managed source, `allowModsToOverrideDenyRules` appearing in one of them does not suffice; `administratorPolicy` has to agree before the option is taken, and whatever `administratorPolicy` holds is also held. In a Cowork cloud session, the option is set aside within the settings served by the organization. Both conditions govern sec-default, the mod that keeps deny rules standing over installed plugins.